**`external_key.recovered`: the all-clear event**

`external_key.recovered` told an organization that its customer-managed encryption key was working again. Anthropic added it to organization webhooks, which were in beta, on November 16, 2026. It arrived together with `external_key.failed`, the event sent when the organization's key management service keeps refusing that key. Between them, the two event types reported both the trouble with a key and its end.